**Parsing amounts: is `float()` fine?**

*Python. Claude Enterprise Analytics API cost amounts arrive as strings. `float(amount)` and done?*

Two things are missing from that plan. The strings are decimals denominated in cents, so you have to divide by 100 to get dollars: `"41280.000000"` is $412.80 USD. You should also parse them as decimals, since binary floating-point parsing is to be avoided for values that might exceed several million dollars. Python's standard `decimal` module covers both steps:

```python
from decimal import Decimal

amount = "41280.000000"          # cents, as returned by the API
dollars = Decimal(amount) / 100  # 412.80 USD
print(f"${dollars:.2f}")         # $412.80
```